`memory/projects/{name}.md` and `memory/context/company.md` are two templates in the memory-management skill of Anthropic's productivity plugin (repository anthropics/knowledge-work-plugins). A project file records the codename, other names and status, followed by What It Is, Key People and Context sections. The skill's made-up sample starts:

```markdown
# Project Phoenix

**Codename:** Phoenix
**Also called:** "the migration"
**Status:** Active, launching Q2
```

The company file has three tables: Tools & Systems, which includes each tool's internal name, Teams, and Processes.